**Errors of access and naming in the canva-creator skill**

Anthropic's small-business plugin, kept in the GitHub repository anthropics/knowledge-work-plugins, includes a skill called canva-creator. The skill carries a reference to the Canva Connect API, the REST interface at `https://api.canva.com/rest/v1`, and that reference lists five error codes for Claude to handle: `PERMISSION_DENIED`, `DESIGN_NOT_FOUND`, `AUTOFILL_FIELD_NOT_FOUND`, `RATE_LIMIT_EXCEEDED` and `JOB_FAILED`. The first three concern what the account may do and whether a request names the right thing.

`PERMISSION_DENIED` has two possible meanings. Either a scope is missing, a scope being one of the OAuth 2.0 permissions such as `asset:write`, or the Canva account is on the wrong tier. Tier matters because the reference marks some features, including reading and autofilling brand templates, as available on Enterprise only. The skill directs Claude to check the tier and ask the user to reconnect Canva with the correct scopes.

`DESIGN_NOT_FOUND` indicates a wrong design ID. The prescribed remedy is to list the designs again and confirm the ID.

`AUTOFILL_FIELD_NOT_FOUND` arises from autofill, the operation that populates a brand template's variable fields and creates a new design. The code signals a template field name mismatch. To resolve it, Claude fetches the template and reads its labels again:

```
GET /brand-templates/{id}
```

The labels appear in `dataset[].label`, with values such as "Headline" or "ProductName".